**Fixed loopback port for Okta and similar identity providers**

Some identity providers, Okta among them, require the port in a redirect URI to match exactly. Claude Desktop on 3P normally uses a free loopback port for each Workforce Identity sign-in to Google Cloud's Agent Platform, which suits Entra ID because it accepts any loopback port. For an exact-match provider, choose a port, register `http://127.0.0.1:<port>/callback` there (or `http://localhost:<port>/callback` if `redirectHost` is `localhost`), and put the same number in the `redirectPort` attribute of `inferenceVertexWorkforceOidc`.